The asset-comps writing style guide (`asset-comps/references/04-writing-style.md` in Anthropic's anthropics/life-sciences repository) permits numbered reference lists such as [1], [2] only in four cases:

- the same source is cited 5 or more times, so it is defined once and referenced by number;
- multiple sources are cited for a single claim;
- the URL is longer than 150 characters and would break reading flow;
- the citation is a licensed database record with no public URL.

For a licensed record, the Sources list gives the database name, record ID and access date, and the text states that the figure is licensed data.